**Q: On Claude Opus 5 I disabled thinking at `high` effort. Same trick on Claude Opus 5.5 and 5.6, right?**

That stops working. Claude Opus 5.5 rejects `thinking: {type: "disabled"}` at every effort level with a 400 that begins `"thinking.type.disabled" is not supported for this model.` The budget form, `{type: "enabled", budget_tokens: N}`, gets the matching error naming `"thinking.type.enabled"`. Omit `thinking` and turn down `output_config.effort`:

```json
{
  "model": "claude-opus-5-5",
  "max_tokens": 1024,
  "output_config": {"effort": "low"},
  "messages": [{"role": "user", "content": "Title this bug report."}]
}
```

Claude Opus 5.6 and Claude Sonnet 5.6 return the same two 400s, on Amazon Bedrock too. They also reject `thinking: {type: "between_tools"}`.